An unrecognized value in the `anthropic-beta` header is a hard failure on the Claude API. The header opts a request in to experimental features, and the API doesn't skip a name it can't accept and carry on. Instead the request ends in a `400` error. The message in that error gives two pieces of advice: consult the documentation at platform.claude.com/docs, where each feature's exact beta name is stated, or try again without the header.